An inconsistent-combination finding, in the Claude Security plugin's configuration interaction audit, is an assignment of option values that the code requires excluded but the program accepts with no error, warning or documented description. Claude classifies each by its traced consequence. A security feature implicitly disabled is reported under class 1, the implicit disabling combinations. The other consequences are an enabled feature made unusable with its code still reachable, attack surface left reachable, and an undefined winner between mutually exclusive features. Combinations that are rejected, warned about or documented are known and are recorded as covered.